During code review, a junior developer at a catering company has written the plain word "bullet" in quotes to describe the list style of a generated menu. Her reviewer wants to know whether that is acceptable.

The docx skill tutorial `docx-js.md`, part of the resume-generator demo in the anthropics/claude-agent-sdk-demos repository, says it is not. It marks as critical that a bullet level in the `docx` JavaScript library takes the constant `LevelFormat.BULLET` as its format, not the string `"bullet"`. `LevelFormat` is one of the names imported with `require('docx')`. The corrected list definition, placed in the Document's `numbering` config, reads:

```javascript
{ reference: "bullet-list",
  levels: [{ level: 0, format: LevelFormat.BULLET, text: "•", alignment: AlignmentType.LEFT,
    style: { paragraph: { indent: { left: 720, hanging: 360 } } } }] }
```

The same tutorial says that the numbering config with `LevelFormat.BULLET` is always the way to get real Word lists.